**On-call runbook: failed requests to Claude Managed Agents**

Use this runbook when an alert fires for calls to the Claude Managed Agents beta endpoints (agents, environments, sessions and related resources).

**Step 1: pull the response body.** These endpoints return the standard Anthropic API error format, which pairs an HTTP status code with a JSON body of three top-level fields: `type`, `error` and `request_id`.

```json
{
  "type": "error",
  "error": {
    "type": "invalid_request_error",
    "message": "Description of what went wrong"
  },
  "request_id": "req_011CRv1W3XQ8XpFikNYG7RnE"
}
```

The outer `type` reads `"error"`. The kind of failure is named one level down, in `error.type`.

**Step 2: rule out credentials.** A 401 `authentication_error` means the API key is missing or invalid, so check what the service is sending. A 403 `permission_error` is a different problem: the key lacks permission for the operation that was attempted.

**Step 3: rule out our own traffic.** A 429 `rate_limit_error` means too many requests were sent. Read the rate limit headers on the response to learn when to retry.

**Step 4: consider the service side.** A 529 `overloaded_error` reports that the service is temporarily overloaded, and the response to it is a retry with backoff. A 500 `api_error` reports an internal server error.

**Step 5: escalate with the right identifier.** When the issue goes to Anthropic, copy the `request_id` from the failing body into the report. It is the value beginning with `req_`, and Anthropic uses it to trace the request end-to-end.